**Why the Claude Tag API locks some domain entries**

If an allow or block entry in a Bundle has a feature that the Claude Tag API can't configure, the API will read the entry but won't modify or delete it. One such feature is an extra condition on the request, reported in `match.condition`. Another is a custom priority, which alters where the entry falls in the order of precedence and which the API doesn't show. A third is a requirement for approval. The response marks any such entry with `read_only` equal to `true`. This applies to the beta API for Claude Enterprise organizations.